Faster meeting prep, more robust plans and deeper client conversations are the three results promised for using Conquest inside Claude. The promise follows a description of viewing client plans, tracking goals and exploring strategies without context switching, with Conquest's AI expert system, Strategic Advice Manager® (SAM), doing the math. This claim is made by the Claude marketplace listing for the Conquest MCP Server.